Claude in Chrome, the browser extension for paid Claude plans, is installed in these steps:

1. Open a Google Chrome window (other Chromium-based browsers and mobile devices are not supported).
2. Find Claude in Chrome in the Chrome Web Store.
3. Click "Add to Chrome."
4. Sign in with Claude account credentials when prompted.
5. Pin the extension by clicking the puzzle piece icon, then the thumbtack next to "Claude."
6. Grant the permissions that let Claude interact with the browser.

The Claude icon then appears in the Chrome toolbar, and clicking it opens Claude in a side panel that stays visible during browsing.